**A short glossary for MCP on self-hosted Claude Managed Agents**

These terms come up when an operator connects a self-hosted Claude Managed Agents server to outside tools. Access to the self-hosted product is requested through your Anthropic account team.

**MCP server.** A Model Context Protocol server gives agents tools for working in another system, such as an issue tracker. The self-hosted server connects to it from inside your network.

**Allowlist.** This is the set of hosts in `mcp.allowed_hostnames`. It starts empty, and the server connects to no MCP host that is missing from it.

**Vault.** Credentials that MCP servers require for authentication are kept in vaults. For an MCP server that uses OAuth, the tokens go in a vault credential of type `mcp_oauth`. The self-hosted server refuses that credential unless it has an encryption key or a secret manager. The Kubernetes and Docker Compose installs set the encryption key.

**8 MiB.** One figure serves two purposes. It is the response size above which the server refuses what an MCP server sends, and it is also the largest amount of a tool result that the server stores.

**Stored result and read result.** These two are not always the same thing. The stored result can be as large as 8 MiB, while the model might read only part of a long one, because long results are shortened.

**`mcp.max_result_bytes`.** This entry belongs to the MCP server settings. An operator lowers it to make the server store less of each MCP tool result than the 8 MiB that it otherwise stores at most.